# An Excel Skill Description, Annotated

The `description` field in an Agent Skill's `SKILL.md` frontmatter is what makes the Skill discoverable to Claude. Anthropic offers this one, for an Excel Analysis Skill, as an effective example:

```yaml
description: Analyze Excel spreadsheets, create pivot tables, generate charts. Use when analyzing Excel files, spreadsheets, tabular data, or .xlsx files.
```

**First sentence: capabilities.** Three concrete activities are named, which answers what the Skill does. Compare `Processes data`, `Helps with documents` or `Does stuff with files`, all of which are too vague to use.

**Second sentence: triggers.** The "Use when" clause answers when the Skill applies. An effective description has both halves.

**Key terms.** The triggers cover several ways of naming the material: Excel files, spreadsheets, tabular data and the `.xlsx` extension.

**Point of view.** Neither "I" nor "you" appears. Descriptions are injected into the system prompt, and a shifting point of view there can cause discovery problems. For that reason "Processes Excel files and generates reports" is good wording, whereas "I can help you process Excel files" and "You can use this to process Excel files" are to be avoided. Always write the field in third person.

**Another kind of trigger.** The Excel clause lists kinds of data, but a clause can also describe the user's request, as the Git Commit Helper example does:

```yaml
description: Generate descriptive commit messages by analyzing git diffs. Use when the user asks for help writing commit messages or reviewing staged changes.
```